Someone may change a Claude Platform resource without going through Terraform, leaving the real object different from what Terraform expects. Detecting this drift with the Anthropic Terraform provider calls for a recurring check made of two commands that share one schedule: a regular plan and a refresh-only plan.

```bash
terraform plan
terraform plan -refresh-only
```